**Prompts that a Claude Code hook's `"allow"` can't suppress**

`"allow"` is the approval that a Claude Code hook, defined in a settings file or a plugin's `hooks/hooks.json`, returns for a tool call. It can't suppress the permission prompt in four cases:

- Reads from network paths.
- MCP tools marked `requiresUserInteraction`.
- Calls to tools that an Agent SDK app marks `always_ask`, unless the permission mode approves the call.
- Connector tools that your organization set to `ask`, in sessions where that setting reaches Claude Code.